**Getting a client's MCP extension support listed**

After reviewing an extension's specification, declaring support and meeting its protocol requirements, the author of a Model Context Protocol (MCP) client may want that work to show up in the public table of client support for official extensions. That table is the community-maintained MCP Extension Support Matrix. The way to get an entry added or changed is to submit a pull request updating the matrix, at github.com/modelcontextprotocol/modelcontextprotocol/pulls.